Naming the academic standard in the teacher plan alone is not enough for Anthropic's `k12-lesson-differentiation` skill, published in the k12-teacher-skills repository; all three tier documents have to carry it too. Claude verifies this by looking for the exact `shared.standard_code` string in each tier document's `eyebrow`, which follows the pattern `"[Grade] [Subject] · [standard_code]"`. The verification is part of a check that otherwise concentrates on plan prose and on blocks specific to one document, since `from_shared` blocks already guarantee the common material. That check is O6, artifact alignment.